Screen share subscription in the Zoom Video SDK for Windows means subscribing to a remote participant's screen share in order to view it. The video-sdk/windows skill of the Zoom plugin, a partner-built Claude plugin, warns that it is "DIFFERENT from video!" and does not work the way video subscription does. The skill covers it in `examples/screen-share-subscription.md` and points to its Video Rendering example for a comparison with subscribing to video.